`ECOSYSTEM_TESTS_FAKE_KEY` is the variable that code in an Anthropic TypeScript SDK ecosystem test project reads when it has to name an API key explicitly, as in a bundler `define` or a Worker binding. Its value is the same as that of `ANTHROPIC_API_KEY`, which a project must never reference explicitly. Steps get `ANTHROPIC_API_KEY` and `ANTHROPIC_BASE_URL` (the mock server) in their environment, so `new Anthropic()` needs no options. The key is not a credential; it is a fixed fake value that only the mock server accepts.